**Keeping Claude's reasoning separate from its SQL**

A Text to SQL application may want Claude to explain how it built a query while still getting SQL that can be pulled out cleanly. Two XML tags handle this: `<thought_process>` holds the explanation and `<sql>` holds the statement. The prompt requests them by ending with "Within <thought_process> tags, explain your thought process for creating the SQL query. Then, within <sql> tags, provide your output SQL query." In the Claude Cookbook's Text to SQL guide of September 23, 2024, the Python function that creates this chain-of-thought prompt is used as follows:

```python
prompt = generate_prompt_with_cot(schema, user_query)
```